**Preparing to train fellow teachers on AI**

A district instructional coach has been asked to help classroom teachers get comfortable with AI. So far she has been collecting blog posts and half-finished slides in a shared folder. Before she commits, she wants to know whether Anthropic offers something organized for people in her role, and how large it is.

Claude Academy, at academy.claude.com, lists a course called "AI Fluency for pK-12 Train the Trainer". Here pK-12 means pre-kindergarten through grade 12, and "train the trainer" refers to preparing someone who will then teach others, which matches her assignment. The course has four lessons. She can find it among the courses on Claude Academy, begin with the first lesson, "Introduction: From learner to trainer", and follow her position through labels such as "Lesson 3 of 4" on the lesson pages.